**Opening the firewall for a terminal coding tool**

A network engineer receives a change request: twenty developers will use Claude from their terminals, and outbound traffic from their subnet is blocked by default. She needs a destination, a protocol and a port.

The tool is the standalone Claude Code command-line tool, signing in through Claude for Government. It needs to reach the Claude for Government gateway address, which is set in the managed settings that connect Claude Code to Claude for Government. The connection uses HTTPS on port 443 and serves three purposes: sign-in, organization settings, and model inference.

She reads the address from the managed settings and allows it on port 443. The gateway is not the whole list. The user's browser needs its own destinations to finish sign-in, and connectors applied to **Claude Code** are reached from the device. Code sessions inside Claude Desktop are a separate case.